Kwame signed in to a Claude apps gateway himself during a trial and no longer needs it. He deleted the gateway's settings and key so that Claude could start scripting his repeated file edits, and he assumed the cleanup was finished.

The feature he wants is Code Mode, an experimental part of Claude Code in which Claude writes JavaScript that makes several tool calls. For the reason `it isn't offered yet through a gateway or proxy`, a Claude apps gateway sign-in adds two steps. Kwame removes the gateway's entries from his user settings, and he runs:

```text
/logout
```

That command also removes saved MCP server logins and plugin secrets. He then connects directly and starts a new session. Had his administrator set up the gateway, had he needed it, or had he been on Claude for Government, the answer would be to turn off Code Mode instead.